**Reselling Claude API access: how to set up customer profiles**

A business that sells API access to Claude, acting as a gateway or a reseller, is covered by user profiles like other platforms. Every company that purchases access from it gets its own profile, which is an opaque ID sent on that company's requests. For example, a reseller with three buying companies creates three profiles. On each of them, the value `passthrough` goes in `access_type`.